**If one setting is rejected while I'm setting up a new Slack channel for Claude, are the other valid settings saved?**

They aren't. When the Claude Tag API (in beta, for Claude Enterprise organizations only) refuses a setting during channel setup, it returns status `400` with the code `slack_channel_set_up_settings_refused`. The channel stays set up, and nothing is stored on it.

The message follows this pattern, where braces mark the parts that vary:

```text
settings.{setting}: {reason}
```

An example is `settings.model: must be a model the organization is offered`. Correct the setting that the message names, then choose one of two routes: change the channel's settings, or send the setup request again. The channel's ID is in `error.details.slack_channel_id`.